Two goals pull against each other when a user's tokens can no longer be refreshed in Sign in with Claude (beta). The app wants lasting access back, so the next sign-in should ask for offline access, the approval that lets an app keep its access. Yet that same sign-in ends the user's tokens on their other devices. An app that stores tokens device by device resolves this by waiting for the user to begin the sign-in. Both rules belong in the handling of the refresh error `invalid_grant`.